**Taking a plugin out of the Claude directory, maybe temporarily**

*I need to pull my plugin while I rethink it. Do I email someone? And can I bring it back later?*

Plugins don't need an email. Open the plugin in the Claude directory developer portal at claude.ai/directory/manage and select **Delist plugin**, which you'll find both in the plugin's menu and on its **Settings** tab. When you want the listing back, go to the **Settings** tab and select **Relist plugin**. That action asks the directory to restore the listing. These portal controls are for plugins; a connector is removed from the directory by emailing `mcp-review@anthropic.com` instead.